Lucía maintains a reusable Terraform module for a media company, and it prints a line naming whoever created each container of agent memories on Amazon Bedrock. Her code already covers IAM users. She needs the fields for people, roles and the root user.

All three sit under `created_by` in the `anthropic_beta_bedrock_memory_store` data source of the Anthropic Terraform provider, which retrieves a memory store, a named container for agent memories. Every field is a read-only String:

- `created_by.person_actor` has `issuer`, the person's identity provider, and `subject`, the person's subject at that identity provider.
- `created_by.role_actor` has `arn`, the IAM role's ARN, and `role_id`, the IAM role's unique ID.
- `created_by.root_user_actor` has only `arn`, the root user's ARN.

The shapes differ, so Lucía cannot read an `arn` in every case: `person_actor` has none. Her module must also handle `created_by` being null, which happens when no creator was recorded.